Fatima's team runs Claude Code on Amazon Bedrock with the `opusplan` alias and has pinned a specific Opus version. After the platform group removed that version from the permitted list, entering plan mode stopped changing models. A friend on the Anthropic API says his sessions simply moved to an older Opus.

The two providers handle a blocked planning model differently. On Amazon Bedrock, Google Cloud's Agent Platform, Microsoft Foundry, and Mantle, plan mode stays on the session's model if the user pinned the version that `availableModels` blocks.

Her friend's behavior belongs to the Anthropic API and Claude Platform on AWS. There, `opusplan` plans with the newest allowed Opus version, provided the allowlist also permits the default Sonnet version. To plan with Opus again, Fatima needs her pinned version and the `availableModels` list to agree, so she should raise the mismatch with the platform group.